A contractor found a sample project and a wrapper library online, and he plans to copy their method calls straight into a native iPhone app that hosts video meetings. He wonders whether everything he saw there exists in the current native library. The partner-built Zoom plugin in Anthropic's knowledge-work-plugins repository tells him not to assume so. Its "Meeting SDK (iOS) Pointers" page, in the meeting-sdk skill, says to use `../ios/references/ios-reference-map.md` to confirm the current API surface of the iOS Zoom Meeting SDK "before assuming wrapper/sample parity." API surface here means what the SDK currently exposes, and parity means that a wrapper or sample matches it. So before porting any call, he opens `ios-reference-map.md` and confirms it against the current iOS Meeting SDK API surface.